**`ref`, `sha`, `#<ref>` and version tags in Claude Code marketplaces**

These three mechanisms let a Claude Code marketplace maintainer hold users on one plugin version:

- `ref` and `sha` on a plugin entry: `ref` names a branch or tag and `sha` names a commit, for `github`, `url`, or `git-subdir` sources.
- `#<ref>` on the add command: users get that branch or tag of the catalog.
- `<plugin>--v<version>` tags: a dependency's version range resolves against them.

```
/plugin marketplace add your-org/your-marketplace#stable
```